`@input_guardrail` and `@output_guardrail` are the OpenAI Agents SDK decorators (Python, `openai-agents` 0.9.3) that a migration to the Claude Agent SDK has to replace. The first validates the user's message and runs concurrently with the agent. The second validates the agent's final answer. Both are registered on the `Agent` and block by returning a `GuardrailFunctionOutput` with `tripwire_triggered=True`, which raises `InputGuardrailTripwireTriggered` or its output variant.

```python
@input_guardrail
def has_dollar_amount(ctx, agent, user_input: str) -> GuardrailFunctionOutput:
    has_amount = bool(re.search(r"\$\d+", user_input))
    return GuardrailFunctionOutput(
        output_info={"has_amount": has_amount},
        tripwire_triggered=not has_amount,
    )
```